Two teams at a board-game publisher compare notes. The rules assistant on Claude Fable 5.1 pings its stored rulebook during lulls to stop it expiring, and the Claude Sonnet 5.6 team asks why that is so cheap.

The reason is the price of a read in Claude prompt caching, which differs by model. As a multiple of base input price:

- 0.025× on Claude Fable 5.2, Claude Fable 5.1 and their Mythos counterparts
- 0.05× on Claude Opus 5.6, Claude Opus 5.5, Claude Sonnet 5.6 and Claude Sonnet 5.5
- 0.1× elsewhere

At 0.025×, a read is nearly free and a miss is far costlier relative to a hit. A keep-alive, meaning the previous request re-sent with `max_tokens: 0`, bills only that read. On the 0.025× models it usually beats the 1-hour lifetime's 2× write for 5-60 minute gaps, unless pauses regularly approach an hour.